Why would a person lose their session on an individual Claude plan when only one of their organizations signed them out? Sessions belong to the person's account, as do trusted devices and push-notification registrations, so ending them extends to individual plans and to every other organization the person is in. OAuth tokens are the single exception, being limited to the Claude Enterprise organization that made the call. This split is how the beta Admin API request `POST /v1/organizations/users/{user_id}/sign_out` behaves.